Code quality, testing, security, and compliance are four kinds of checks that a team may want built into its software development lifecycle (SDLC). A plugin in the claude.com marketplace is presented for that purpose: according to its listing, it consists of AI agents that integrate all four checks into the SDLC. That plugin is called Qodo Skills, and it links Claude Code with the Qodo platform.